**Finding the beta MCP and context management types in the Java SDK**

*I've used the Anthropic Java SDK for a while on the standard endpoint. Now I need the beta MCP connector and context editing classes, and they aren't in the package I normally import from. Where are they?*

Beta-endpoint types have their own package, `com.anthropic.models.beta.messages`. You will find `BetaMcpToolset` and `BetaRequestMcpServerUrlDefinition` there for MCP, plus `BetaContextManagementConfig` for context editing. The same package defines `BetaMessage`, `BetaStopReason` and its own `MessageCreateParams`.

```java
import com.anthropic.models.beta.messages.BetaContextManagementConfig;
import com.anthropic.models.beta.messages.BetaMcpToolset;
import com.anthropic.models.beta.messages.BetaMessage;
import com.anthropic.models.beta.messages.BetaRequestMcpServerUrlDefinition;
import com.anthropic.models.beta.messages.BetaStopReason;
import com.anthropic.models.beta.messages.MessageCreateParams;
```

That last class carries no `Beta` prefix, even though it is a beta type. These imports pair with calls to the Claude API through `client.beta().messages()`.